**`worktree.bgIsolation: "none"` in Claude Code**

`worktree.bgIsolation: "none"` is a Claude Code setting that lets background sessions edit the working copy directly, without `EnterWorktree`. It was added in version 2.1.143 on May 15, 2026, and is intended for repositories where worktrees are impractical.

```
worktree.bgIsolation: "none"
```